**Q: We sign in with Google Workspace. Can I limit Claude apps gateway access by Google group, and what if I'd rather not set that up?**

Set `oidc.issuer` to `https://accounts.google.com` to sign developers in with Google Workspace. Google's id_token doesn't include groups, so group-based `allowed_groups` or `managed.policies` work only once you configure `oidc.google_groups`.

Skipping `oidc.google_groups` leaves you with email domains. Use `oidc.allowed_email_domains` for membership gating, meaning who is allowed in, and `managed.policies.match.email_domain` to decide which policy a developer is assigned. The issuer setting in `gateway.yaml` is the same in both cases:

```yaml
oidc:
  issuer: https://accounts.google.com
```